A developer in Lisbon opens a pull request and signs off for the evening. Overnight a check fails, a reviewer in Denver leaves comments, and a merge conflict appears. Nothing moves until morning, and their manager wants that gap closed without letting software merge code unsupervised.

PR Steward, a beta agent in Anthropic's Claude Ship, works on review feedback, failing checks and merge conflicts in the cloud. Because of that, review doesn't wait for the developer to come back.

On the manager's second concern, PR Steward is designed to leave approving and merging to the team. Anthropic's advice is to use branch protection to require the approvals the team wants before anything merges. The manager sets those required approvals through branch protection, and PR Steward handles the feedback, checks and conflicts.